Each key and value in a `tool_use` block's `input` is held back by the Claude API until it is complete; this is the default when a Messages response streams. While the model generates a value, there might be a delay between events. Once the API has the whole key and value, it emits them as multiple `content_block_delta` events containing chunked partial JSON.